**First time trying `/claude-api preserved-thinking-migration`. Where does it begin and how do I know it's finished?**

It begins with Step 0, which sets the scope, a quality bar and a baseline. From there it follows a scan, measure, fix, re-measure pattern on a harness that already exists, looking for edits to earlier turns that invalidate `thinking` blocks on preserved-thinking models such as Claude Fable 5.1 or Sonnet 5.5.

```
/claude-api preserved-thinking-migration
```

It finishes at Step 4 with two deliverables: the break profile and the changes. The steps are meant to be executed in order, and presenting the break profile, the ranked causes and the measured result of each fix is part of the run.